Comparing before and after, an operator at a scooter-repair chain finds one ticket-tool credential gone following a downgrade. The older version still issues per-agent tokens.

This is a self-hosted Claude Managed Agents rollback to a release with workload authorization grants (beta), which get each agent an OAuth access token. Set `agent_identity.wag`, then replace each missing or changed `wag` credential with the usual steps for giving an agent access, including this request:

```bash
curl -sS --fail-with-body "$ANTHROPIC_BASE_URL/v1/vaults/vlt_011CZkZDLs7fYzm3hXhGLUvx/credentials" \
  -H "x-api-key: $ANTHROPIC_API_KEY" \
  -H "anthropic-version: 2026-10-21" \
  -H "anthropic-beta: managed-agents-2026-04-01,self-hosted-2026-12-01" \
  -H "content-type: application/json" \
  -d '{
    "display_name": "Tickets",
    "auth": {
      "type": "wag",
      "mcp_server_url": "https://mcp.example.com/tickets",
      "scope": "tickets:read"
    }
  }'
```

If the scope or tenant you sent is missing or `null` in the response, delete that new credential and add it again. Hosts removed for the rollback return to the `mcp` lists and `CMA_MCP__ALLOWED_HOSTNAMES` only afterward. If a restore took place, first repeat post-backup deletions and access stops.